Workspace Admin is the Claude Platform role that manages a workspace's settings and members. It isn't sufficient alone for adding service accounts, which also requires the organization developer or organization admin role. The action happens on the Claude Console's Service accounts page (`platform.claude.com/keys/service-accounts`): select **Add to workspace** in the account's menu or on the account's own page. Filtering that page's list by workspace shows which service accounts a given workspace contains.